Auth failures start appearing on a developer's machine in the middle of work on a bedtime-story app, under a browser login he has used daily without trouble. He begins drafting a checklist: network settings, workspace IDs, a CLI reinstall.

One step belongs ahead of all of those. `ant auth login`, the interactive sign-in of Anthropic's `ant` CLI, stores a profile whose refresh token is used to renew short-lived tokens. That refresh token eventually hard-expires. Its lifetime doesn't slide forward with use, so daily activity offers no protection.

When a profile that used to work starts failing auth, sign in again before debugging anything else:

```sh
ant auth login --profile stories
```

Interactive login is meant for development on your own machine. CI jobs, servers and containers should use Workload Identity Federation instead.